"Run this one's model requests in the US," says the ticket for a furniture maker's assembly-help assistant. The developer first tried adding a sentence about location to the system prompt, then went looking for an actual setting.

Claude Managed Agents (beta) has one: `inference_geo`, a pin on the agent that fixes its inference geo. It goes in the object form of `model`, alongside `id`, and it takes exactly two values, `"us"` or `"global"`. The response carries the value back in the agent's `model` object, so Python code can confirm it:

```python
agent = client.beta.agents.create(
    name="Geo-pinned assistant",
    model={
        "id": "claude-opus-5-6",
        "inference_geo": "us",
    },
    system="You are a helpful assistant.",
)

print(f"Inference geo: {agent.model.inference_geo}")
```

Not every model supports the field. If the developer sets `inference_geo` on one that doesn't, the API answers with a 400 error.